**Design note: taking a Claude API agent loop from weather demo to auto-review endpoint**

*Goal.* The endpoint starts a compliance agent that reads a structural report, looks up the relevant building codes through a tool, and writes risk findings to the database one by one as it works. An agent here means an autonomous version of Claude that runs both sides of the messaging loop without a human in the middle. It gets a task, picks a tool, and executes code in a loop until Claude decides that the task is done.

*Baseline.* The starting point is a small Python demo on `claude-sonnet-5` that asks what to wear in Austin, using a mock `get_weather` tool. It completes in two API calls and one tool execution. The first response stops with `tool_use` to request the weather, which the model has no way to know by itself, and the second stops with `end_turn` and gives the clothing recommendation.

*What stays the same.* The shape of the loop is identical: observe, decide, act, repeat. A review may involve dozens of tool calls that search the building-code library and look up specific code sections, but each iteration follows the pattern of the demo. Responsibilities also carry over. The application owns the loop and the tools, and Claude owns the reasoning. Claude requests a tool that the team defined, and the team's `run_tool(name, tool_input)` function executes it against a database or an API.

*What changes.*

- Real tools replace the hardcoded weather lookup.
- Results stream back to the UI as server-sent events.
- Findings are persisted to a risk-finding table.